Watching the wrong thread is one reason a Claude Managed Agents (beta) stream shows buffered events but no live previews. Each connection previews only the thread it reads, so a turn that ran elsewhere produces no `event_start` or `event_delta` there. In a multiagent session, for instance, a subagent's previews appear on that subagent's own thread stream and not on the session-level stream. To work out which thread ran, call `GET /v1/sessions/{session_id}/threads` and review the session's threads.